**Decision guide: is Claude Academy's "AI capabilities and limitations" the right course for you?**

*You use generative AI, or are about to, and its behavior seems random.* Take this course. It runs about 3.5 hours, includes one quiz, and builds an accurate mental model of what large language models can and cannot do. Its topics are next-token prediction, knowledge, working memory, steerability and context limits.

*You have no technical background.* That is no obstacle. The course has no prerequisites and assumes no earlier experience with AI tools. Educators, students, knowledge workers and team leads are all part of its intended audience.

*You want to understand the machine.* The course is built on four properties of generative AI, and it treats each as a spectrum running from capability to limitation:

| Property | Question it answers |
|---|---|
| Next Token Prediction | Where do the answers come from? |
| Knowledge | What does the model know, and why can it be confidently wrong? |
| Working Memory | What is it paying attention to right now? |
| Steerability | How much control do instructions give you? |

*You want to develop your own skills as a collaborator.* Look at the companion course, "AI Fluency: Framework & Foundations". It teaches the four human competencies of the 4D Framework: Delegation, Description, Discernment and Diligence. "AI capabilities and limitations" covers the machine properties to which those competencies respond.

*You want both and wonder where to start.* Either order works. Finishing AI Fluency first lets you recognize where each property connects to the 4Ds, but it is not required.